The Corporate Development (Corp Dev) template in the S&P Global plugin's tear-sheet skill has a "Never cut" list that applies when a profile of an acquisition target runs past its 2-page target. Three parts are on it: Business & Product Overview (section 2), the core table of the Financial Summary (section 5) and Integration Considerations (section 8). Space has to be recovered from other parts of the tear sheet, following the template's cut order.